**What is Server4Agent? I saw the name in the Claude marketplace and can't tell what it's for.**

Server4Agent is a plugin in the Claude marketplace for publishing the apps that an AI builds. Its listing opens with the line "Publish the apps your AI builds" and names five kinds of project that can go live: web pages, sites, APIs, bots and scheduled jobs. Each one goes live at its own URL, according to the listing, on a server that keeps it running. The plugin's purpose is therefore the step from having something built to having it online at an address. The listing page has an "Add to Claude" link.